What does Claude see after running a form checker that came packaged with its instructions? It sees the result and nothing more: a confirmation such as "Validation passed", or a specific error message. The program executes through bash on the virtual machine, and its code does not load into the context window. A script like `validate_form.py` behaves this way when it is bundled in an Agent Skill, the directory-based package of expertise that Claude uses on Claude Platform.